**Object keys come back in a different order from Postgres**

Transcript entries whose keys are reordered after a round trip through Postgres are expected with the Claude Agent SDK for TypeScript's reference adapter. The cause is the `jsonb` column that `PostgresSessionStore` uses. Nothing in the `SessionStore` contract is broken: it asks `load()` for deep equality rather than byte equality, and the SDK never byte-compares entries. Application code should avoid byte comparisons on them too. Where the exact bytes must survive, the fix is a `text` column or a `json` column, the latter keeping the text as-is.